Marisol runs nightly test jobs for a logistics startup, and each experiment has left behind a setup that her agents once used. Her list is now cluttered with entries that nobody needs, and she wants to remove them one at a time from a cleanup script.

The Claude API has a beta endpoint for this, Delete Environment. It removes one environment, chosen by its ID, when it receives `DELETE /v1/environments/{environment_id}`, and it answers with a confirmation of the deletion. Marisol's script loops over the stale IDs and sends one request per environment:

```bash
curl https://api.anthropic.com/v1/environments/$ENVIRONMENT_ID \
    -X DELETE \
    -H 'anthropic-version: 2026-10-21' \
    -H 'anthropic-beta: managed-agents-2026-04-01' \
    -H "Authorization: Bearer $ANTHROPIC_API_KEY"
```

Each successful reply carries `"type": "environment_deleted"`, which she logs as proof that the removal went through.